**Design note: why traffic separation comes before accepting the ZDR terms**

*Context.* On Claude Platform, a vendor whose customers (end customers) apply to Anthropic for zero data retention (ZDR) must accept the Platform Zero Data Retention terms. An admin does this in the Verification Portal.

*Constraint.* Acceptance is not limited to one workspace. It turns on ZDR access to the covered models in every workspace that lacks 30-day retention, and the Default Workspace is among them. If unapproved end customers send traffic through such a workspace, they would get ZDR there.

*Design.* Two workspaces exist before the admin accepts:

- A ZDR workspace, reserved for end customers with Anthropic's approval.
- A 30-day retention workspace for all other end customers, including those still under review. Every request they make to a model that the terms cover goes here.

*Exception for later dates.* Anthropic may have given the vendor a later date for a specific model. That model's traffic is then separated by that date instead. To use the model with ZDR before the date, the vendor accepts the terms. A vendor that uses only a model with a later date can accept without finishing the separation first. A vendor that also uses other covered models must separate their traffic before accepting.

*After acceptance.* The vendor checks that access is on and leaves all end-customer traffic where it is. A customer's requests move only once that customer is approved. The Enterprise Frontier Safeguards terms are no substitute for the Platform Zero Data Retention terms, and if the latter don't show in the portal, the account team can help.